# MCP Apps: Interactive Interfaces for the Model Context Protocol

MCP Apps is an extension to the Model Context Protocol (MCP) that lets an MCP server deliver an interactive user interface to a host, the application that receives and displays that interface. It was proposed in SEP-1865, an MCP proposal created on 2025-11-21 on the Extensions Track, which follows the extension approach of SEP-1724 and now has the status Final.

## The gap it addressed

When SEP-1865 was written, MCP had no standardized way for a server to hand a rich, interactive interface to a host. Use cases that needed visual presentation and interactivity beyond plain text or structured data were blocked as a result.

## Three mechanisms

The design in SEP-1865 connects a server's interface to the host in three steps.

1. **Declaring the interface.** A server models each interface as a UI resource. UI resources are predeclared, and their URIs use the `ui://` scheme.
2. **Linking it to a tool.** A tool points to its UI resource through metadata. That reference is how the resource is associated with the tool and how it is discovered.
3. **Exchanging messages.** The UI lives in an iframe, and messages travel both ways between the iframe and the host. The messages use MCP's standard JSON-RPC base protocol.

Each mechanism builds on a concept that MCP already had: resources carry the interface, tools reference it, and JSON-RPC carries the conversation between UI and host. These descriptions reflect the design as it was accepted, and the current MCP specification takes precedence where the protocol has changed since.